Revoking a token does not undo what the token already did to a Claude Enterprise MCP tunnel's certificates. An organization that revokes its setup token after setup, as it should, still has the certificate authority (CA) that the token added, and Anthropic continues to trust it. The same holds for a CA that nobody wanted. Removing trust takes a different step: an Owner, meaning someone with the Owner or Primary Owner role, must revoke the CA itself.